**Why one stall ends a Claude Code turn normally and another causes a retry or error**

The outcome depends on how far Claude got before data stopped arriving. With the response already finished, the turn closes as usual. With no text block or tool call completed, and none begun after thinking ended, you get a retried request or a turn that ends in an error. Both outcomes follow the same event: Claude Code aborting the stalled connection at the end of the `Waiting for API response` countdown.